**Fallback: a standing request for updates**

A request for regular updates, written into the system prompt, is the substitute for turn-scoped reminders on Claude Platform. Turn-scoped system messages are beta `messages` entries with `"clear_at": "next_user_message"` that can ask a quiet agent for a status after several silent tool-calling steps. Where that message type isn't available, the application asks Claude in the system prompt to give regular updates, with the same aim of keeping users informed through a long turn.